**Q: I assumed Claude just summarizes each PDF separately. Will it notice if two of a company's filings disagree?**

That assumption undersells it. Claude Opus 5.5 reads uploaded documents against each other and catches where one contradicts another. It can spot a risk factor in the 10-K (the annual SEC filing) that doesn't match the revenue assumptions in the 10-Q (the quarterly filing), or an undisclosed regulatory requirement that changes the company's timeline. The documents have to be in context at the same time for this to work, so upload them together. You can also request the check outright: "Flag anything in the filings that contradicts management's guidance or earnings narrative." Confirm any finding that changes your valuation against the filings themselves.